# Code review: the CA step in an MCP tunnel runbook

A pull request documents a Helm install of a Claude Enterprise MCP tunnel with the "Your own CA" option, in which you create the certificate authority (CA) and give it to the stack's setup component. The draft reads:

```text
1. Copy the company CA's ca.crt and ca.key into the working directory.
2. Repeat with a new CA for each extra cluster.
3. Replace the CA in the week it expires.
```

**Line 1: change required.** This option puts the CA key in the deployment. On Kubernetes, whoever can read the namespace's Secrets gets the key, and on Docker Compose, whoever can read `data/` does. The company CA stays out. Generate a CA for this tunnel only, in a new and empty directory:

```bash
(umask 077; openssl req -x509 -newkey ec -pkeyopt ec_paramgen_curve:secp384r1 \
  -pkeyopt ec_param_enc:named_curve -nodes -sha384 -days 1825 -keyout ca.key -out ca.crt \
  -config <(printf '%s\n' '[req]' prompt=no distinguished_name=dn x509_extensions=ca \
    '[dn]' 'CN=MCP Tunnel CA' '[ca]' basicConstraints=critical,CA:TRUE,pathlen:0 \
    keyUsage=critical,keyCertSign,cRLSign subjectKeyIdentifier=hash))
```

The command needs OpenSSL 3 and bash or zsh. It writes an elliptic curve key on `secp384r1` to `ca.key` and a certificate named `MCP Tunnel CA` to `ca.crt`, with `pathlen:0` and key usage limited to `keyCertSign` and `cRLSign`.

**Line 2: change required.** Clusters on the same tunnel can share a CA. If one was already created for this option, is active on the tunnel, and hasn't been refused by setup, take its `ca.crt` and `ca.key`. The creation step and the step of adding the CA with an Owner are then skipped.

**Line 3: change required.** The final week is too late. This CA is valid for 1825 days, which is 5 years, and the replacement belongs more than 90 days before the expiry date.